**Q: My understanding is that CodeWords covers both web apps and back-end integrations with things like Slack and Notion. Is that right?**

That's right, according to the CodeWords listing in the Claude marketplace. The listing describes two kinds of things you can build with the plugin. One is full-stack web apps, which are deployed to your own URL. The other is backend automations, which connect to Slack, Gmail, Notion, and, in the listing's words, "hundreds of other services." In both cases the listing says you work from conversation, describing what you want while CodeWords writes the code, connects the services, and deploys to the cloud.